**From webhook to live meeting media: signaling, media, keep-alive**

To get from a Zoom webhook to a working media stream, a bot needs two WebSocket connections and a way to monitor liveness. Signaling comes first, media second and keep-alive third. That sequence forms Steps 3, 4 and 5 of the Real-Time Media Streams (RTMS) bot example in the Zoom plugin, which lives in anthropics/knowledge-work-plugins under `partner-built/zoom-plugin`. All three steps follow the webhook. The JavaScript library doing the socket work is `ws`, loaded with `const WebSocket = require('ws')`.